An address that one agent simply wrote itself gains nothing by being passed to a second agent on Claude Managed Agents (beta), because Claude's own output is not an accepted origin. What matters is how the URL first reached the agent passing it along. One case deserves attention: if Claude directly calls a custom tool that echoes its input, the echoed result counts as accepted even though Claude composed it, unless it is marked `is_error: true`. This is how `web_fetch` treats URLs in a multiagent session.